Digests for a Claude Enterprise MCP tunnel release come in a set of three, one each for the chart, the gateway image, and the client image, and every one starts with `sha256:`. Copy them, together with the chart version, from the MCP tunnel releases page. The registry is the wrong place to get them, because older signed releases pass the signature check too. The same values replace the placeholders in the verification and build commands.